**Q: We run two communities with very different rules. Do I have to write a separate Claude moderation function for each?**

One function covers both. In the Claude Cookbook recipe "Building a moderation filter with Claude" (published March 3, 2024), the rules are the descriptions or examples listed under the "BLOCK" and "ALLOW" categories, and you customize the filter by editing that text. The recipe names this as a key benefit of the approach.

Its Python helper, `moderate_text(user_text, guidelines)`, inserts both arguments into a prompt, sends it to `claude-haiku-5-5`, and returns the label. Since the guidelines are an argument, the recipe reuses the helper unchanged:

```python
classification = moderate_text(comment, example_guidelines)
classification = moderate_text(title, rollercoaster_guidelines)
```

The first string holds general rules and the second holds rules for a rollercoaster forum. Write one such string per community.